Every time a nonprofit's program director tries a new AI tool, she spends the first hour explaining what her team is aiming for, which projects are open and what happened last quarter. She wonders whether any agent could arrive already knowing that background.

Asana's Claude Marketplace listing addresses this with the Asana Work Graph. According to the listing, everything in Asana runs on the Work Graph, and the result is that agents start with a team's goals, projects, and history. Those are the three things the director keeps retyping. The agents in question include Asana AI Teammates, which the same listing says are powered by Claude so that they can reason through multi-step work inside a team's workflows.